**Q: What does "your organization's sign-in to its cloud provider is not used" mean in Claude Code's `/status`?**

The computer's managed settings set a cloud credential variable that conflicts with the in-app sign-in from your Enterprise Admin Console connection. On that computer, Claude Code neither uses nor offers in-app Google, Workforce Identity, or Entra ID sign-in. It signs model requests with the credentials on the computer instead, for example with the file that `GOOGLE_APPLICATION_CREDENTIALS` names.

The message appears in the **Managed settings (remote)** row of `/status`, and that row also names the variable responsible. Which variables have this effect depends on the provider, Google Cloud's Agent Platform or Microsoft Foundry, and on the base URL entered on the console's **Connection** page.